# The lifecycle of External Storage in the Claude API

External Storage, part of the Claude API's beta organization endpoints, is a bucket in an organization's own cloud account that the organization registers through the API. Six endpoints manage it.

```
POST   /v1/organizations/external_storage
GET    /v1/organizations/external_storage
GET    /v1/organizations/external_storage/{external_storage_id}
POST   /v1/organizations/external_storage/{external_storage_id}
POST   /v1/organizations/external_storage/{external_storage_id}/activate
DELETE /v1/organizations/external_storage/{external_storage_id}
```

Registration and verification are separate steps. Create External Storage, the `POST` to the collection path, records the bucket with the status `pending_configuration`. Verification waits until activation. Activate External Storage, the `POST` ending in `/activate`, verifies pending storage and makes it available. When the storage is already available, active or draining, the activate call runs no check and returns it unchanged.

Two read endpoints show what exists. The `GET` on the collection path lists the organization's External Storage with the newest entries first, and the `GET` with an `external_storage_id` returns a single one in the organization.

Update External Storage is the `POST` to an individual storage's path. It changes the name or clears it, and the storage's status does not restrict it.

Deletion does depend on status. Delete External Storage removes storage at once in three cases: when it is pending configuration, when it is available, and when it is active but has never been attached. An exception applies to all three: immediate deletion does not happen if an Enterprise Frontier Safeguards workspace policy lists the storage. Any storage that cannot be deleted at once produces a 400 error whose text says what to do next.